**Does a customer's zero data retention follow its linked requests?**

It does not. A customer whose own Claude Console organization has zero data retention gets no benefit from that setting on requests that a platform runs for it and bills to it. The same is true of the customer's other retention settings, its encryption keys, and its business associate agreement (BAA). All of these belong to the customer's organization, while the requests are processed in the platform's organization. That separation between who pays and where requests run is how Anthropic's linked billing beta works.